Two months separated a deprecation notice from a planned retirement in late 2026: Anthropic made the announcement on September 30 and set November 30, 2026, as the retirement date on the Claude API. The recommended destination for affected applications was Claude Sonnet 5.5. To find code that the notice covered, search for `claude-sonnet-4-5-20250929`, the ID of Claude Sonnet 4.5.